**What `pluginConfigs` leaves out: sensitive options**

The Claude Code `pluginConfigs` setting records only the non-sensitive answers from a plugin's `userConfig` configuration dialog. Sensitive options go to a different place. On macOS, Claude Code puts them in the Keychain, and if the Keychain rejects the write, it falls back to `~/.claude/.credentials.json`. On a platform that has no supported keychain, `~/.claude/.credentials.json` is where Claude Code stores them.